**Which Claude Code version added matcher values for Notification hooks**

Matcher values for Notification hook events became available in Claude Code with version 2.0.37, one of two changes recorded for that release. The second concerned output styles rather than hooks. Authors of an output style gained a new option to place in its frontmatter, and the option is called `keep-coding-instructions`.